**Office-hours notes: four short questions about Claude Mythos 5.2**

A platform team at a verified organization kept these notes from a session on Claude Mythos 5.2, the version of Claude Fable 5.2 that requires verification.

An analyst assumed that a model released on November 9, 2026 would know about events in September 2026. The release date and the cutoffs are different things. Mythos 5.2 has a training data cutoff of June 2026 and a reliable knowledge cutoff, the date through which its knowledge is most extensive and reliable, of June 2026 as well. Claude Fable 5.2 and Claude Haiku 5.5 have the same reliable cutoff. Claude Opus 5.6 and Claude Sonnet 5.6 extend to October 2026. For Mythos 5.2, later material should be supplied in the prompt.

A project lead asked how long the model can be counted on. Its status is "Active (verification required)", and Anthropic will retire it no sooner than November 9, 2027. The roadmap records that day as a lower bound.

A reviewer could not find safety evaluations filed under the Mythos name alone. They appear in the system card that Claude Fable 5.2 and Claude Mythos 5.2 share, which also sets out the deployment decisions for both models.

A front-end developer wanted replies to arrive sooner without switching models. Fast mode addresses this: in Messages API requests it delivers Mythos 5.2 output faster. It is charged at premium pricing, so the standard $8 input and $40 output rates per million tokens should not be used to estimate a fast mode bill.